While setting up an analysis, a bioinformatics technician watches a package install stop with a message from `pip`, Python's package installer. It says that the index `does not provide upload-time metadata`. She wonders whether the index is misconfigured and whether she has to find another place to get the package.

In Claude Science (beta), the message means that `pip` has no way to check how old that index's releases are. Age matters because some Python installs in Claude Science skip PyPI releases that came out less than seven days ago, as a guard against hijacked releases. When `pip` reports missing upload-time metadata, the fix is to ask Claude to retry the install. A message such as "Please retry that install" is enough.